**Troubleshooting guide: when Zoom Team Chat channel operations fail**

This guide follows the advice of the team-chat skill in the Zoom plugin, a partner-built Claude plugin published in Anthropic's knowledge-work-plugins GitHub repository. The skill describes two typical things an integration does with channels in the Zoom Team Chat API, and each has its own likely point of failure. Start by deciding which of the two the integration was attempting.

**Case 1: the integration was listing channels.**

An app usually lists the channels visible to a user so that the user can select where something should go. If that list cannot be retrieved, check the app's scopes first. A scope is a permission granted to the app, and the one to look for here is:

```
chat_channel:read
```

The team-chat skill says that an absent `chat_channel:read` accounts for many "can't list channels" issues. The plugin's `/setup-zoom-oauth` workflow, which helps choose the auth model, scopes and redirect flow for a Zoom app, is where the plugin handles scope selection.

**Case 2: the integration was creating a channel.**

Channel creation is the skill's second use case, and it comes with two conditions: the API has to support it, and the account policy has to permit it. When creation fails, look at the account's administrative settings. The skill cautions that policies set by Zoom admins can stand in the way of creating a channel.

**Summary of the checks**

1. Listing fails: verify that `chat_channel:read` has been granted.
2. Creating fails: find out whether an admin policy on the account blocks it, and whether the API supports the creation being attempted.